A help desk technician at a media agency has a queue of tickets: Claude Desktop on third-party (3P) can't get Google credentials on the office network. The agency uses the Google Cloud (Anthropic managed) provider with a helper script that runs `gcloud`, and the firewall allows only `claude.googleapis.com`.

That host handles model inference and the model list for this provider, but authentication uses others. Google auth token exchange needs four more hosts, including when it comes from a helper script that runs `gcloud`:

- `oauth2.googleapis.com`
- `sts.googleapis.com`
- `accounts.google.com`
- `iamcredentials.googleapis.com`

The technician asks the network team to allow all four on the perimeter firewall, by hostname, over HTTPS on port 443. The other Google provider, Google Cloud's Agent Platform, needs the same four hosts for token exchange, although its inference goes to a different host, such as `<region>-aiplatform.googleapis.com` for a single region.